# Decision guide: lasting or turn-scoped system message?

The Claude Messages API accepts `role: "system"` messages inside `messages` on supported models such as Claude Opus 5.6. By default one renders, meaning the model receives its text, on every request that includes it. Setting `clear_at: "next_user_message"` makes it *turn-scoped*, so it stops rendering once a later user message exists. That option is in beta and needs the `mid-conversation-system-clear-at-2026-08-21` header.

**The instruction should last.** Leave `clear_at` unset. The message joins the stable history and can be cached: on the following turn, move your `cache_control` breakpoint past it or rely on automatic caching.

**The guidance covers one turn.** Make it turn-scoped when you first send it, then leave it in place. Deleting an ordinary system message afterward is the wrong tool.

**An earlier instruction needs revising.** Append a new system message. Rewriting or removing the old one invalidates the prompt cache from that point, and on models with preserved thinking it invalidates all later thinking blocks, which can yield a 400 error.

**You need a tool change or `output_config`.** Use a separate system message without `clear_at`. Turn-scoped content is limited to a string or `text` blocks, and `tool_addition`, `tool_removal` or `output_config` on it returns a 400 error.

**You are writing the history yourself.** In few-shot examples or a transcript imported from another system, a turn-scoped message that already has an assistant turn and a user message after it never renders. When the model should read the text, omit `clear_at` so it appears on every request. Otherwise, omit the message.

**You are resending a conversation with the thinking blocks Claude returned.** The previous advice does not apply. Every message stays exactly as it was, including its `clear_at` value.